`agent.tool_use`, `agent.mcp_tool_use` and `agent.custom_tool_use` are the Claude Managed Agents events that can announce a call needing approval. When a call evaluates to `ask`, its event carries `evaluated_permission === 'ask'`, and the session goes idle while it waits for a decision. The client supplies that decision by sending `user.tool_confirmation`. Async tools are the exception to the pause: only the call in question waits, and the session might never emit the idle.